**Hmm, I sent a request with the memory tool turned on and the response just stops at a `tool_use` block saying `view` on `/memories`. No final answer. Did something break?**

Nothing broke; it's your application's turn. Claude's memory tool is client-side and follows the standard tool-use loop of the Claude API. The block you received looks like this:

```json
{
  "type": "tool_use",
  "id": "toolu_01C4D5E6F7G8H9I0J1K2L3M4",
  "name": "memory",
  "input": {"command": "view", "path": "/memories"}
}
```

Run that operation against your own storage, put the output in a `tool_result` block whose `tool_use_id` matches the `id` above, and send the conversation back so that Claude can carry on. Check each path before acting on it, since your handler must reject anything outside `/memories`.